**`expires_at` on a Claude message batch**

`expires_at` is a timestamp field on a batch object from Anthropic's Message Batches API, the API for processing many Messages requests asynchronously. In the example output of the Claude Cookbook's Python batch processing tutorial (October 8, 2024), it fell exactly 24 hours after `created_at`, the batch's creation timestamp. The two values for batch `msgbatch_01GgqTz9XzriGNHzTSGZsJJ8` matched down to the microsecond, one day apart:

```text
Created: 2024-10-08 00:46:30.694748+00:00
Expires: 2024-10-09 00:46:30.694748+00:00
```